**Terminal runbook: before you plan a mixed Anthropic Terraform configuration**

Run these checks when one configuration for Anthropic's Terraform provider, on the Claude API, holds both organization resources (such as `anthropic_workspace`) and Managed Agents resources. That layout takes two provider blocks, each limited to the access it needs.

1. **Create the organization-level profile.** As an organization admin, sign in with `ant auth login --profile admin --scope org:admin`. A profile is a named credential, and each login makes its profile the active one.

2. **Confirm the aliased block names that profile.** It must not contain `workspace_id`, which this block can't set. Every organization resource and data source points at it through a `provider` line:

```hcl
provider "anthropic" {
  alias           = "admin"
  organization_id = var.organization_id
  profile         = "admin"
}

resource "anthropic_workspace" "research" {
  provider = anthropic.admin
  name     = "research"
}
```

3. **Make a workspace login active again.** The unaliased default block serves each resource that has no `provider` line, and at a terminal it uses the active profile, which step 1 left as `admin`. Run `ant profile activate default`. When no profile is named `default`, run `ant auth login --profile default` instead.

4. **Check that the workspace exists.** Managed Agents resources on the default block land in whichever workspace its credential acts in, and that workspace has to exist before the plan.

5. **Repeat step 3 after any later login.** A block with no `profile` argument takes what the environment offers. After `ant auth login --profile research`, it uses `research` too, unless an environment variable ranks earlier in the credential lookup order. If `research` belongs to an organization other than the block's `organization_id`, the provider halts with an error before planning or applying.